**We have negotiated pricing through an Amazon Bedrock private offer. I figured we'd start on Claude Platform on AWS now, sort out the offer next month, and get the difference credited. Does that work?**

No, the discount won't reach backward. On Claude Platform on AWS, private offer pricing starts when the offer is accepted, and usage from before acceptance can't be discounted retroactively.

Since you already hold a Bedrock private offer, talk to your Anthropic or AWS account representative before you sign up, so the discount covers your very first request.

Order also matters for teams moving from an existing Anthropic organization. When a private offer is part of that move, finish signing up for Claude Platform on AWS before the offer is accepted.